**What does `StreamError::Event` mean?**

*Saw `anthropic::StreamError::Event` in our logs. Rust, Claude API. Meaning?*

It is how the Claude API Rust SDK represents an API error that occurs in the middle of a stream, meaning the streamed response had already begun when the error came. The variant has a `kind()` method, which your error handling can call to inspect it. One related behavior matters when you see this in logs: the SDK does not retry a stream once it has started, so no second attempt was made on your behalf, and any resend has to come from your own code.